A solo developer runs an invoice-sorting agent for a bakery chain with self-hosted Claude Managed Agents on Docker Compose. She is midway through preparing an upgrade from 0.17.0, has two Compose directories, and isn't sure which one should get the replacement for the sample server API key.

Both should. She sets `CMA_SERVER__API_KEY` to the new key in the old `.env` and in the new `.env`, having already stopped clients and her own workers and waited for sandboxes to save their memory store files. In the running release's Compose directory, which is the new one only after an upgrade, she saves the logs and restarts the server:

```bash
docker compose up -d
```

Then she distributes the key to her clients and starts them and her workers again.